**Q: I already serialize `messages` before `resumption`, so I figure the ordering requirement for prompt caching on Claude Models on Google Cloud (Google managed) is handled. Right?**

Only partly. With prompt caching and Resumable Messages (beta) on that platform, `resumption` isn't the only field that belongs after `messages`. Any top-level field whose value changes during the turn goes there too. A resuming request is allowed to change fields such as `max_tokens` and `server_timeout_minutes`, so if yours varies them, place them after `messages` in every request body. For example, a body that raises the output limit on resume should list `messages` first, followed by `max_tokens` and `resumption`.

The Python, Go, Java, and PHP SDKs are the exception. With those, you skip the ordering and keep `max_tokens` unchanged across the turn.